A reviewer who queries the Compliance API Activity Feed for human-access events and gets zero results should not report that the organization's Claude API traffic went unprocessed by Anthropic's systems. Automated safety systems may well have handled it, and they write no `anthropic_access` events. The supportable conclusion is that no person at Anthropic viewed the covered content. That is what an empty feed signifies under Access Transparency, the feature that records human access by Anthropic personnel.